How does a security team that wants Anthropic's verification-gated Mythos model ask for it? The team's organization first works out which Anthropic verification program covers what it intends to do, and then applies to that program. One such program is the Cyber Verification Program. Only organizations verified this way are given Claude Mythos 5 (`claude-mythos-5` on the Claude API).